Organization settings > Claude Science is the admin page, found at claude.ai/admin-settings/claude-science, where Claude Science gets enabled for a Team or Enterprise organization. The person who turns it on must be an Owner or Primary Owner. Claude Science is a beta feature that adds scientific research tools to Claude, such as connecting to remote compute and writing and running analysis code.